**Q: I came across a plugin called "What If the Stress-Tester Built This" and the name tells me almost nothing. What is it, and who is behind it?**

"What If the Stress-Tester Built This" is a plugin listed in the Claude marketplace on claude.com, and its listing credits it to Lex from SigmaStudioz. The listing states its purpose as "Run the worst day before trusting a plan," so a plan gets tested against its worst day first and is trusted only afterward. The plugin also gives what the listing calls a plain-verdict review when someone asks to have the Stress-Tester take a look. Its marketplace page has an "Add to Claude" link.